To tell the Claude API which organization member to retrieve, a caller writes that User's ID into the URL path itself. On the Get User endpoint, the route is `GET /v1/organizations/users/{user_id}`, and the placeholder in braces is replaced with the ID as a string. That placeholder is the path parameter `user_id`, and Get User has no other path parameter.